Who decides whether your customer qualifies for zero data retention (ZDR) on Claude? If Anthropic told you that your customers apply to Anthropic directly, the standard instructions for offering ZDR give way to a different process. On Amazon Bedrock, eligibility then begins only with Anthropic's approval, so your part is to send every such customer an enrollment link and check whether approval has come through. The process to follow is named "Let end customers apply for zero data retention".